**Making home folders read-only goes too far**

Having moved Claude's programs into a system folder on his Linux cluster, Anders considers making users' home folders read-only. Separately, a user reports that a plugin's program won't run there.

With `sshHostProgramsPreinstalled` set to `true`, Claude Desktop's SSH remote sessions run the remote server and Claude Code from the root-owned `/usr/libexec/claude-desktop-ssh`. The SSH user's home directory must still be writable, though. It holds the remote server's socket, token, and log under `~/.claude/remote/run/<id>/`, uploaded files under `~/.claude/uploads/<session-id>/`, and synced plugins with their programs under `~/.claude/remote/plugins/<id>/`.

That location explains the plugin report. Plugin programs stay in the home directory, so a `noexec` mount or an application allowlist can stop them from running. Anders keeps the home folders writable.